**Q: I found the Kiteworks MCP Server in the Claude marketplace, but the page is pretty short. Where are the docs?**

The documentation for the Kiteworks MCP Server is at https://developer.kiteworks.com/mcp-landing-page.htm, on the developer.kiteworks.com domain. The Claude marketplace listing links to that address under the label "Documentation." The listing itself gives a brief description of the plugin, which connects AI assistants to a Kiteworks instance through the Model Context Protocol (MCP), and a list of five key features: file management, folder operations, search, user information, and OAuth 2.1 security.